A surgeon planning a first investigator-led study is unsure whether to randomize patients, what outcome to measure and roughly how many people to enroll. The research summary produced by the clinical-trial-protocol skill in Anthropic's anthropics/healthcare GitHub repository gives starting points in one part of its template:

```markdown
## Study Design Recommendations
- **Suggested Study Type:** [RCT, single-arm, etc.]
- **Phase Recommendation:** [Phase 1, 2, 3, etc.]
- **Primary Endpoint Suggestions:** [Based on similar trials]
- **Sample Size Considerations:** [Preliminary thoughts]
```

It covers a suggested study type such as an RCT (randomized controlled trial) or a single-arm study, a phase recommendation, and suggestions for the primary endpoint, the main outcome measured, based on similar trials. The sample size considerations are preliminary thoughts only, and the README says generated protocols do not substitute for professional biostatistician review.